Lucía, a product manager at a travel-software firm, has a finished MCP server and an unsent email draft asking where to hand it in so that it can appear in Claude's app catalog.

The route she needs is the developer portal at claude.ai/directory/manage. That is where organizations submit MCP servers for review and inclusion in the Claude Connectors Directory, the catalog of connectors shared by claude.ai, Claude Desktop, Claude Mobile, Claude Code, and Cowork. Portal submission is the third step, so Lucía first reviews the submission guidelines and confirms that the server meets security and compatibility standards. Who does the submitting depends on the plan: anyone on a paid Claude plan can submit, while on Team and Enterprise plans it is an Owner who does so.